`budget_reached` on an `idle` Claude Managed Agents (beta) session blocks new messages: a `user.message` returns 400 until the budget is raised or removed. This affects dynamic workflow runs, because stopping them and continuing them both rely on a `user.message` to the agent. Raise or remove the budget first, then send the request.